Campaign briefs aimed at a team's own audiences and channels, and drafts that use its voice and formats, are what the Claude skills `/campaign-plan` and `/draft-content` deliver after customization. Getting there means linking a CMS and analytics, telling Claude the audience segments, channel mix, and style guide, and showing it brand guidelines plus earlier campaigns that performed well. The package holding both skills is the pre-built Marketing plugin that Anthropic publishes.